Copying container images into a private registry is routine for the engineer behind a municipal parking app. She wants Claude to reach the permit MCP (Model Context Protocol) server with credentials created automatically, but she cannot find an image for the credential tool.

For MCP tunnels on Claude Platform (research preview, access by request), that tool is the setup component: the `setup` binary, shipped inside the `mcp-proxy` image that also holds the tunnel's routing proxy. In programmatic access mode it authenticates over Workload Identity Federation, fetches the tunnel token, generates a CA (certificate authority) and server certificate, and registers the CA with Anthropic. The same binary provides `renew-cert`.

Its name depends on the deployment tool. Under Helm it is the setup Job, a pre-install hook. Under Compose it is the `setup` service, in a Compose profile. It does not run in manual mode.